The founder of a small startup has only a handful of engineers. She can't spare them for months of training a model on company data, and she wonders whether others in her position found a way around that.

Aura Intelligence, a startup with limited engineering resources, weighed the same constraint when it chose Claude in Amazon Bedrock. According to Anthropic's case study, Aura valued Claude's ability to deliver high performance without extensive fine-tuning, which is the further training of a model for a particular task. Technical leader Setareh Lotfi explained: "We don't have as much engineering power these days. Something out of the box that solves the problem and doesn't need too many contexts and fine-tuning—that was the biggest evaluation gap."